Three teams at a sports-ticketing company want to call Claude. The box-office system is written in C#, the fan website in TypeScript, and the demand-forecasting scripts in Python. An architect has proposed writing a shared HTTP wrapper and porting it to each language by hand.

Claude Platform already offers client SDKs, which are client libraries for calling the Claude API, for Python, TypeScript, C# and other languages. Each team can use the library for its own stack, and the Client SDKs reference documents them. The quickstart also has working examples for Java, PHP, Ruby and Rust. A Ruby project, for instance, adds the SDK like this:

```bash
bundle add anthropic
```

For credentials, an SDK reads the `ANTHROPIC_API_KEY` environment variable automatically. After `ant auth login`, it uses the CLI sign-in automatically unless that variable is set.